**Two ways to get a first draft of a Claude skill**

Facing a blank `SKILL.md`, an author has two options. One is to work by hand: sum up the task in a sentence and note what a good outcome would be. The summary serves as the skill's `description` field, and the remaining notes turn into the instructions Claude follows. The other is to let Claude help with the drafting and revise its output afterward. For that route, ask Claude to use the skill named skill-creator.